**Giving someone more models or more usage in Claude for Government**

When a person in a Claude for Government organization needs access to different Claude models, or needs a larger usage allowance, promoting them from User to Owner will not help, since promotion affects only their powers in the admin portal. Which models a person may call on and how much they may use them are both set by the **seat tier**, while admin portal permissions come from the **role**.